Selecting **Shadow mode** for **Mode** is only half of what activates shadow mode in Inference hooks for Claude Enterprise. The option sits under **Failure handling** on the Inference hooks settings page. The other half is **Enforce verdicts**, which has to be on for prompts to flow to the AI security server, the organization's endpoint that returns allow or deny verdicts. With both in place, the server's verdicts on live traffic are visible and a deny blocks nothing. The settings page confirms the state with a badge that reads **Shadow mode — not blocking**.